# Worked example: two attendees at "Cyber at the Frontier, Level 1"

Consider two hypothetical colleagues who sign up for Anthropic's workshop "Cyber at the Frontier, Level 1: Defend at the Speed of AI", which teaches the use of Claude for cyber defense. One is an analyst in security operations. The other is an engineering leader who owns the security of her team's code.

**Do both belong there?** They do. Anthropic's intended audience spans security individual contributors and leaders, from engineers and analysts up to managers, directors and VPs. Security operations is one of the named areas, along with application security, cloud and infrastructure security, IT, and risk and compliance. Engineering leaders who own their code's security are listed as a group of their own.

**What plan do they leave holding?** Each builds an incident response plan during the workshop. It covers the first hour of an incident and has clear owners.

**What do they track afterward?** Both are given 30-day next steps and three numbers to follow:

- The time from finding to a fix running in production. This number ends at production, so a fix that the engineering leader's team has only drafted has not yet reached the end point.
- People-minutes per fix, a measure of the human time that each fix takes.
- Findings closed with proof, which counts the findings whose closure comes with proof.